The datapack-builder skill in Anthropic's Investment Banking plugin gives Claude two formatting lists for Excel data packs. Always applied are bold, left-aligned headers; right-aligned numbers; 2-space indentation for sub-items; a single underline above subtotals; a double underline below final totals; frozen panes on row and column headers; minimal borders, only where structurally needed; and a consistent font, typically Calibri or Arial 11pt. Never included are borders around every cell, multiple fonts or font sizes, excessive formatting or decoration, and charts unless they are specifically requested.